The Chamelio connector for Claude supports delegation to the Chamelio agent, which is Chamelio's AI legal agent. Questions that span several contracts, and comparisons between contracts, are the kinds of work Claude can hand over to it. Chamelio, a platform for in-house legal teams, lists this connector on the Claude marketplace.